**Q: MMRM vs multiple imputation in the clinical-trial-protocol skill: what's the difference?**

Anthropic's clinical-trial-protocol skill (anthropics/life-sciences repository) describes both as primary approaches to missing data, and both rest on the MAR (missing at random) assumption. They differ in how they treat the gaps. MMRM, the Mixed Model for Repeated Measures, is meant for continuous endpoints measured at multiple timepoints, and it includes all data without imputing anything. Multiple imputation fills in missing values using MICE (multiple imputation by chained equations) or a similar method. The skill specifies 20-50 imputations, with the results combined via Rubin's rules. The choice between them depends on the endpoint and the design.